The `ai-tool-handoff` skill in the corporate-legal plugin of Anthropic's claude-for-legal repository does not entirely replace the output of a bulk-review tool such as Luminance or Kira with its own judgment. It follows the checking level recorded in the practice profile at `~/.claude/plugins/config/claude-for-legal/corporate-legal/CLAUDE.md`. If that file says to spot-check 10%, the skill tells Claude to "check 10%, not 100%."